# Design Note: Role-Based Setup in Claude Cowork

Claude Cowork reads from folders and connected services to produce finished work. Its setup is organized around the user's role.

**Entry points.** Setup takes place inside a conversation. A user types `/setup-claude` in a new conversation and presses enter. For new users, a **Set up Cowork** banner launches the identical flow. Setup is not limited to a single run, because the `/setup-claude` skill can be used again at any time.

**Sequence.** Each choice in the flow leads to the next:

1. The user picks a role.
2. The user installs a plugin matched to that role.
3. The user connects the tools the plugin uses. These include Slack, Google Workspace or Microsoft 365, and whichever systems that role works in.

**The plugin as the unit of setup.** One plugin packages three things for a role: skills, connectors, and slash commands. The effect is that a person who completes setup has a starting point for real work and does not face an empty session.

**Extending the result.** The plugin and connections chosen during setup can be added to later. A user can browse all plugins in Cowork, and can add further connectors from **Customize** in the sidebar. Someone who connected Slack during setup and later needs another service goes to Customize to add the connector.